A smart-home assistant ships an update that adds a brightness field to its lighting tool. Households have conversations that stay open for days, and the developer wants them to get the new field without invalidating the model's earlier reasoning.

Editing the definition inside `tools` fails the Claude API's preserved-thinking prefix check (`tool_schema_changed`), which needs the record before each `thinking` block unchanged. The way forward depends on a beta.

Without `inline-tools-2026-09-15`, no append-only form expresses a change under the same name. The changed text has to be offered as a tool with a new name, added like any late tool: appended with `defer_loading: true` and announced by `tool_addition`.

Under the `inline-tools-2026-09-15` beta, the app appends a `tool_addition` that carries the new definition instead. `tool_addition` needs a model that accepts mid-conversation system messages; Claude Sonnet 5 does not.